A craft brewery's production planner runs entirely on Claude Platform on AWS. The batch scheduler calls the Messages API, while the ingredient-ordering agent lives in Claude Managed Agents. The developer wants a stronger model to coach both parts mid-task and wonders whether each API needs its own model shortlist.

One shortlist is enough. The advisor tool, which lets a faster executor model consult a more capable advisor model, is in beta on AWS for both APIs, with the same 15 models:

- Claude Haiku 4.5 and 5.5
- Claude Sonnet 4.6, 5, 5.5 and 5.6
- Claude Opus 4.6, 4.7, 4.8, 5, 5.5 and 5.6
- Claude Fable 5, 5.1 and 5.2

No Claude Mythos model appears there. Being listed also doesn't make every combination legal: a Messages API request whose executor and advisor aren't a valid pair gets a `400 invalid_request_error`.